A bug-triage agent reads reports from the public and downloads reference code from a Git hosting site. Its developer reasons that the site is safe to allow because the agent only reads from it and was never handed a token for writing.

Claude Managed Agents (beta) environments grant network access by host, not by operation. Once a host is in `allowed_hosts`, the sandbox can send it uploads such as `git push` and package publishing. The sandbox can also use any credential a command supplies, even one that someone hid in text the agent reads, such as a bug report. A prompt injection, meaning instructions planted in that text, could use any reachable host to copy files out.

The developer should list only hosts they operate or trust, avoid shared-hosting domains where anyone can publish, and set a `permission_policy` on `bash` if the agent keeps that tool.